`save-or-export` is the component of the Lusha plugin for Claude that stores Lusha contacts or companies from the current conversation. It offers two destinations. It can save the records to a Lusha Workspace table, or it can export them to the user's CRM (customer relationship management system), with Salesforce, HubSpot and other supported CRMs named as targets.